**Short-answer review with model answers: MCP tunnels on Claude Platform**

These questions cover MCP tunnels, a research preview on the Claude API that exposes private Model Context Protocol (MCP) servers to Claude.

**1. A developer has never deployed a tunnel. What comes first?**
The quickstart comes first. It is the shortest path to a working tunnel, running Docker Compose with a sample MCP server, and it gets a tunnel working locally before any production configuration.

**2. Name the two conditions for an active tunnel.**
The tunnel has an active CA certificate, and the tunnel stack (cloudflared plus the proxy, both inside your network) is connected.

**3. From where can the upstream servers then be reached?**
They are reachable from Claude Managed Agents and from the Messages API. Tunnels created through the Claude Console are not offered as connectors in claude.ai.

**4. How does a Messages API request for a tunneled server differ from one for any other remote MCP server?**
It differs only in `url`. The entry goes in the `mcp_servers` array, and the body and `anthropic-beta` header follow the standard MCP connector format. The host takes the form `<subdomain>.<your-tunnel-domain>`, for example `https://echo.YOUR_TUNNEL_DOMAIN_HERE/mcp`.

**5. Cloudflare carries the traffic. What can it observe?**
It cannot read request or response payloads. It receives connection metadata: a cloudflared host fingerprint, the egress IP address of the host running cloudflared, the tunnel's assigned `*.tunnel.anthropic.com` subdomain, and connection timing and byte-volume.

**6. What is Cloudflare's formal role?**
Cloudflare provides the outbound transport and is a subprocessor for the research preview. Its agreement with Anthropic restricts how it uses the connection telemetry.